Project instructions are a personalization feature of Claude that helps Claude understand the specific context and requirements of one particular project. Their reach is limited: they apply only to chats within that project. This distinguishes them from Instructions for Claude, the account-wide setting whose contents are applied to all of a user's conversations.